Twinkle Hub is a listing in the Claude marketplace on claude.com that puts government and parliamentary open data in one queryable interface. It draws on seven jurisdictions: the United States, the United Kingdom, Taiwan, Hong Kong, South Korea, Japan and Singapore. The listing sums up the material as legislation, court rulings, parliamentary records and procurement.